**Create Session across three platforms**

Create Session, the beta Claude Managed Agents endpoint at POST `/v1/sessions`, starts a session for an agent inside an environment, which defines the container configuration. It is reachable through `https://api.anthropic.com`, through Claude Platform on AWS, and through Google Cloud (Anthropic managed). The curl examples for these three routes use an identical JSON body and identical `Content-Type`, `anthropic-version` and `anthropic-beta` headers. What changes from one platform to the next is the URL and the way the request is authenticated.

```bash
-H 'Content-Type: application/json' \
-H 'anthropic-version: 2026-10-21' \
-H 'anthropic-beta: managed-agents-2026-04-01'
```